Kenji is writing the code that handles output from a bulk job at an insurance software company. He needs to know how many kinds of outcome a single request can have, so that his code has a branch for each.

In the Claude API's Message Batches, where many Message creation requests are sent together, the processing result for one request is a `MessageBatchResult`. It is defined as one of four types:

```
MessageBatchResult = MessageBatchSucceededResult or MessageBatchErroredResult or MessageBatchCanceledResult or MessageBatchExpiredResult
```

The result belongs to a request, so Kenji's code examines it request by request. Four branches cover the definition: `MessageBatchSucceededResult`, `MessageBatchErroredResult`, `MessageBatchCanceledResult` and `MessageBatchExpiredResult`. Code that handled only success and error would miss the canceled and expired types.